Availability of Security posture in the Compliance API means two things: the Activity Feed records attestation activities, and the results endpoint returns control results. It requires a Claude Enterprise organization, Security posture (the claude.ai page of recommended security controls) being available to that organization, and the Compliance API enabled on its parent organization. A Compliance Access Key with the matching scope is needed too. Other plans and Claude Console organizations get no such activities, and the endpoint answers them with 404.